Who should be able to have Claude send mail or upload files? Hannah, IT lead at a construction company, must answer before rollout. The remote Microsoft 365 connector for Claude Desktop on 3P offers a control for each answer. Write scopes are the permissions, such as `Mail.Send`, behind these actions.

Microsoft Entra enforces three options:

- **Every remote connector user**: open the admin consent link and select **Accept**.
- **Specific users**: revoke the write scopes for the tenant, then grant them user by user.
- **Nobody**: revoke the write scopes.

```text
https://login.microsoftonline.com/YOUR_TENANT_ID/adminconsent?client_id=07c030f6-5743-41b7-ba00-0a6e85f37c17
```

For users on chosen devices only, Claude Desktop managed configuration enforces the limit. Hannah blocks the write tools on the other devices with `toolPolicy` in the `m365` entry of `managedMcpServers`. This fragment blocks one tool:

```json
"toolPolicy": {
  "outlook_send_mail": "blocked"
}
```

These controls cover the service at `microsoft365.mcp.claude.com`.